Commuters read delay explanations that a tram operator's Java back end streams from Claude. One catch-all block handles every failure, and the team can't tell an error sent inside the stream from a rejected request or a network fault. The Claude API's Java SDK offers classes in `com.anthropic.errors` that run from narrow to broad:

```java
try {
    // stream from Claude
} catch (SseException e) {
    // error event in a stream
} catch (AnthropicServiceException e) {
    // error response
} catch (AnthropicIoException e) {
    // connection failure, client timeout, mid-stream drop
} catch (AnthropicException e) {
    // final catch-all
}
```

`SseException` covers only error events in a stream. `AnthropicServiceException` covers every error response plus those stream events, which is why it follows `SseException`. `AnthropicException` covers all of that along with the connection failures, client timeouts, and mid-stream drops that `AnthropicIoException` handles.